**New to Claude Desktop on 3P here. Where on my computer do I find the things Claude produces?**

Look in one of two places. In Claude Desktop on 3P, which is Claude Desktop running on a third-party provider your organization configured, Claude writes artifacts and scheduled-task results to `~/Claude/` in your home directory. In Cowork sessions, files that Claude creates in a project are saved in that project's folders.

Projects in Claude Desktop on 3P aren't shared between users, so keep any files that teammates need in the file sharing or repository tools you already use.